**One tag for the whole company, grouped with its siblings**

Support lead Farida wants a tag that every team in her Linear workspace can put on issues, and she wants it filed under a group with related tags. Her question is how to avoid tying it to a single team.

The linear-api skill reference in Anthropic's claude-tag-plugins repository gives the answer for the Linear GraphQL API. Labels are created with:

```graphql
issueLabelCreate(input: {name, color, teamId, parentId, description})
```

A null `teamId` makes a workspace label, which is what Farida wants. The `parentId` input is used for label groups, so it places her label in the group.

Before creating anything, she can check for duplicates with `issueLabels(filter, first)`. That field lists workspace labels, or team-scoped labels when a `team` filter is given. A single label is read with `issueLabel(id)`.